A product manager for a live note-taking tool asks her engineers which Claude model gets words onto the screen quickest once it starts writing. The measure she is after is output tokens per second (OTPS), the rate at which a response is generated between its first and last token.

The Claude Cookbook's latency measurements, published November 2, 2026, compared three models on the Claude API at medium effort, adaptive thinking and standard speed. Haiku 5.5 was the fastest in the lineup at 581 output tokens per second. Sonnet 5.5 wrote 236 and Opus 5.5 wrote 153.

That puts Haiku 5.5 first on her list for raw writing speed, but her team should time whole tasks too. In the same test Haiku 5.5 wrote many more tokens per task, and latency shifts with service conditions, so the figures may not replicate from run to run.